**I'm new to this and just found tldraw on the Claude marketplace. I assumed it's only for flowcharts, but I also need to rough out some app screens. Am I out of luck?**

Flowcharts are only one of the things it covers. The tldraw listing on the Claude marketplace names four kinds of drawing you can ask Claude for: a flowchart, an architecture diagram, a wireframe, or a mind map. A rough layout of an app screen is a wireframe, so your case is on that list. According to the listing, you ask for the drawing and it appears.